**`time_bucket_width` and its range requirements**

`time_bucket_width` splits results from Claude Platform's beta Usage and Cost Analytics API into UTC buckets of `1m`, `1h`, or `1d`. Setting it to any value makes `ending_at`, the exclusive end of the range, a required parameter. The `1m` width also shortens the allowed span: a per-minute request can cover 24 hours at most.